Whether you hold a private offer decides how you accept terms for Claude Opus 5.6 on Claude Models on Google Cloud (Google managed). With one, acceptance happens in Cloud Marketplace, and the `enableModel` API then enables the model's location. Without one, you use the model card: click **Enable**, respond to its questions, and agree to the terms. Either path comes after your project's consent to the Advanced AI Safety Addendum in Model Garden. Together these are the first two of three steps for turning on data sharing, the setting that opens this model's prompts and responses to Anthropic.